Claude Code quits with an error as soon as Elena launches it in her terminal. It worked the previous evening, she hasn't changed her settings, and a teammate in another city reports the same thing. Both are signed in with `/login` to their company's Claude apps gateway, the self-hosted service that sits between Claude Code clients and the model provider.

A startup error like this matches what Claude Code does when the gateway can't be reached: sessions signed in to an unreachable gateway exit at startup with an error. Elena should check whether her machine can reach the gateway's URL and tell the team that operates the gateway.

A different case exists when the gateway is reachable but has ended the session and answers with a `401`. Some launches then open signed out of the gateway and others exit.